Every morning Kenji's agent asks again to run the same test command. He has started keeping his own list of approved commands so that he can offer a "don't ask again" button.

The TypeScript Agent SDK makes the list unnecessary. Its `canUseTool` permission callback can receive `suggestions`, an optional `PermissionUpdate[]` of suggested permission updates that stop the user being prompted again for this tool. Bash prompts can include a suggestion with the `localSettings` destination. Returning it in `updatedPermissions` writes the rule to `.claude/settings.local.json`, where it persists across sessions.

```typescript
import type { CanUseTool } from "@anthropic-ai/claude-agent-sdk";

// ask is the app's own prompt
const canUseTool: CanUseTool = async (toolName, input, options) => {
  const choice = await ask(toolName, input, options);
  if (choice === "always")
    return { behavior: "allow", updatedPermissions: options.suggestions };
  if (choice === "once") return { behavior: "allow" };
  return { behavior: "deny", message: "Declined." };
};
```

His prompt hides "always" when `options.suppressAlwaysAllowRule` (Agent SDK v0.3.268 or later) is `true`.